# Design note: model IDs for Claude Desktop on 3P with Amazon Bedrock

This note records the choices an administrator makes when writing `inferenceModels`, the list of models that the picker offers, for Claude Desktop on third-party (3P) with Amazon Bedrock as the provider.

**Where IDs come from.** In Claude Desktop 20.12914.0 or later, the **Choose a model** menu in the in-app configuration window lists Claude models by name before **Test model discovery** has been run. On AWS, that early list is absent for Amazon Bedrock Mantle and in AWS GovCloud Regions. It is also absent in a single region of Google Cloud's Agent Platform. A deployment behind a gateway that uses its own names should add the models that the test found instead.

**Geography.** Outside the US, a model marked **(global)** carries a `global.` ID, and AWS can process its requests in any Region. An ID with a geography's prefix keeps requests in that geography:

```json
{
  "inferenceModels": ["eu.anthropic.claude-sonnet-5"]
}
```

**Display names.** The picker can't turn an application inference profile ARN into a readable name. For such an entry, use the object form, put the ARN in `name`, and put the display name in `labelOverride`. Claude Desktop continues to send `name` to Amazon Bedrock. Gateway routing aliases are handled the same way.

**Context window fields.** An ID recognized as a model with a native 1M context window, such as `us.anthropic.claude-opus-5`, needs neither `supports1m` nor `prefer1m`. Setting them has no effect on the window that a session assumes. For Claude Desktop versions earlier than 2.19675.0, separate guidance covers sessions that run through an LLM gateway.